A manufacturer's policy engine decides whether employee requests to Claude may proceed, using enums for several payload values. The developer's parser throws on any value outside an enum, and she needs a rule for what to substitute.

Her engine is an AI security server for Inference hooks, a feature limited to Claude Enterprise organizations. Anthropic sends it signed request bodies called frames, and the protocol can gain new values. For four cases it specifies a fallback:

| Unrecognized item | Treat as |
| --- | --- |
| New `source.client` value | `null` |
| Unknown `reason` value | `null` |
| `sensitivity_labels` object with an unknown `type` | `not_checked` |
| `content` object with an unknown `type` | `not_sent` |

She should normalize these during parsing and let her ordinary rules produce an allow or deny verdict. Throwing would be costly if it ended in an error status, since any non-200 response is a webhook failure rather than a verdict.